**Bare-bones event loop for Claude, no helper**

*Need a snippet: Python, Claude Opus 5.6, streaming, no helper object. Just show me what kinds of events come through.*

Add `stream=True` to an ordinary `messages.create()` call in the Anthropic Python SDK and iterate over the result directly:

```python
for event in client.messages.create(
    model="claude-opus-5-6",
    max_tokens=64000,
    messages=[{"role": "user", "content": "Write a story"}],
    stream=True,
):
    print(event.type)
```

Every pass through the loop receives one raw event, and `event.type` names its kind, so the output is a list of event types rather than the story itself. This is the low-level form. It uses less memory than the `messages.stream()` helper, but the SDK builds no final message for you. When you want `text_stream` or `get_final_message()`, use `messages.stream()`, which is the recommended helper.